**`MCP_INSPECTOR_DAEMON_TOKEN`**

`MCP_INSPECTOR_DAEMON_TOKEN` is the inter-process communication (IPC) token that `mcpdo` presents to its daemon, or uses to start it. If the variable is unset, the `mcpdo` command that starts the daemon generates a token, and the daemon publishes it to `mcpdod.token`. `mcpdo private` sets the variable. `mcpdo` is the experimental Model Context Protocol (MCP) connection client in the `@modelcontextprotocol/inspector` package.